The tax-prep skill, part of Anthropic's small-business plugin, fixes the order of its work with the rule "Books first, then tax materials." It describes this dependency as "not optional." The reason that the skill gives is that an estimate calculated on unreconciled books is a number the owner will send to the IRS. Closing and reconciling the books therefore comes before any tax calculation.